**Honest beginner question: why can't I find a FedRAMP authorization for a Claude model itself?**

Because FedRAMP doesn't certify models. Anthropic explains that FedRAMP and DoD Impact Levels are certifications for cloud services, meaning infrastructure, platform and software as a service (IaaS, PaaS, SaaS). AI models are software components, not cloud services. Claude models deploy within authorized environments, and customers maintain their compliance posture through the hosting platform. The question to ask is where the model runs. Claude for Government, Amazon Bedrock in AWS GovCloud and Google Vertex with Assured Workloads are FedRAMP High environments, and the authorization attaches to them rather than to the Claude model inside.